"The tunnel is at capacity" is the troubleshooting case to follow when the tunnel client's log of a Claude Enterprise MCP tunnel contains an `at capacity` line. One exception exists, and it is specific to Helm: an older `at capacity` line from a pod that shows `2/2` under `READY` doesn't send you to that case. The connection check searches for this line together with `relay authenticated`, and a healthy result doesn't include it.